**Q: I'm trying to attach a file to a beta session in Go, and `client.Beta.Sessions.Resources.New` won't compile. What's the method called?**

The method is `Add`. In the Anthropic Go SDK (anthropic-sdk-go), the beta `client.Beta.Sessions.Resources` service has no `New` method. You pass a context, the session ID as a string, and an `anthropic.BetaSessionResourceAddParams` value. The SDK sends `POST /v1/sessions/{session_id}/resources` and returns `*anthropic.BetaManagedAgentsFileResource` along with an error.

```go
func addFile(ctx context.Context, sessionID string, params anthropic.BetaSessionResourceAddParams) (*anthropic.BetaManagedAgentsFileResource, error) {
	return client.Beta.Sessions.Resources.Add(ctx, sessionID, params)
}
```

Here `client` is your SDK client. The guess is understandable, since `client.Beta.Deployments` and `client.Beta.Vaults` both create objects with `New`, but session resources use `Add`.